**When a SIEM shows nothing from Claude Code**

An empty SIEM after configuring Claude Code's OpenTelemetry export may mean the exporter is failing. Claude Code reports failures from the exporters you configure as errors tagged `[3P telemetry]`, short for third-party, in the log that this command writes:

```bash
claude --debug-file <path>
```

The test that tells you whether this step is needed is simple. Run a session under the SIEM configuration, send one prompt, and see whether the SIEM received `claude_code.user_prompt`.